**Q: I've worked with plenty of connectors, and I had Within's Claude plugin down as offering a single search tool for artifacts and nothing more. Right?**

That undercounts it. The Within plugin, which brings an organization's processes and operational knowledge into an AI assistant such as Claude, lists four tools with "artifact" in their names. Two are search tools: `search_artifacts` and `search_artifact_text`. The other two are retrieval tools that begin with `get_`: `get_artifact_content` and `get_artifact_details`. So the plugin's Claude marketplace listing has separate entries for searching artifacts and searching artifact text, and separate entries for an artifact's content and its details. These four sit alongside the plugin's process tools, such as `search_processes`.